**Which Garvan researchers got AI for Science support from Anthropic?**

Two senior researchers at the Garvan Institute of Medical Research received support through Anthropic's AI for Science program. One is Professor Joseph Powell, whose research looks at how genetic differences between people act to cause disease. The other is Professor Daniel MacArthur, who works on diagnosing rare genetic conditions. MacArthur holds a joint position: he is based at both Garvan and the Murdoch Children's Research Institute, and he works at the Centre for Population Genomics, a joint initiative of those two institutes.